Judgment and accountability remain with the advisor while Claude helps teams work across clients' financial lives: that is how one partner of Anthropic described its use of Claude, adding, "That is how AI should work in any profession built on trust." The account appears on the Claude for Financial Advisors page and comes from Mercer Advisors, a firm that says it builds family offices aligned with the interests of its clients.